`inference_geos[]=not_available` selects usage from models released before February 2026, meaning those prior to Claude Opus 4.6 and Claude Sonnet 4.6. Those models don't support the `inference_geo` request parameter, so their usage reports return `"not_available"` for that data residency dimension. The filter applies to `/v1/organizations/usage_report/messages`, in Claude Platform's legacy Usage and Cost API for Claude Console organizations:

```text
inference_geos[]=not_available&group_by[]=model&bucket_width=1d
```

New integrations are advised to use the Usage and Cost Analytics API (beta).